`APITimeoutError`, under the `Anthropic::Errors` namespace, is how the Anthropic Ruby SDK reports that a Claude API request ran out of time. Timeouts are among the failures that the SDK retries by default, up to two times, for three attempts in all. The class is a subclass of `Anthropic::Errors::APIConnectionError`, and its `cause` holds the underlying exception.

```ruby
anthropic = Anthropic::Client.new(timeout: 20)

begin
  anthropic.messages.create(
    max_tokens: 1024,
    messages: [{role: "user", content: "Hello, Claude"}],
    model: :"claude-opus-5-6"
  )
rescue Anthropic::Errors::APITimeoutError => e
  puts(e.cause)
end
```